Approving a tool call and adding a follow-up message in the same request returns `400` from a self-hosted Claude Managed Agents server, unless the session uses async tools. Pairing the approval with a tool result or with a second approval fails the same way. The event behind this rule is `user.tool_confirmation`. Split the request so that the confirmation goes out alone and the message follows in its own request.